The `scribe` skill of the partner-built Zoom plugin for Claude limits its browser-microphone pattern, in which audio chunks are uploaded repeatedly for Zoom Scribe transcription. The skill says the pattern is best kept as a lightweight demo or a constrained fallback, and that it should not be chosen first for a true live-transcription product. If the requirement is truly live media stream ingestion or lower-latency continuous audio, the skill routes to `rtms` instead.